Before checking credentials or events in a Zoom project on Windows, a developer should establish which kind of integration it is. A project may embed meetings with the Zoom Meeting SDK, or it may rely only on a REST `join_url`. The Zoom plugin for Claude makes this the first check in its "Meeting SDK Windows 5-Minute Preflight Runbook": the project must be confirmed as a Meeting SDK embed path for Windows, under the step named "Confirm Integration Surface".